**Architecture review tomorrow. How does an always-allow Inference hooks server differ from the Compliance API for capturing transcripts?**

The difference is who starts the transfer. With the Compliance API, your system polls: it asks Anthropic for data. With Inference hooks, available only to Claude Enterprise organizations, Anthropic pushes. It sends each frame (a signed `POST` carrying the transcript) in real time to an HTTPS service you host, called the AI security server. That server returns `{"action": "allow"}` unconditionally and then persists the frame.

Treat them as alternative routes to capturing transcripts. One point to raise in the review: with hooks enforced, your server's round trip adds to the latency of every governed request in the organization, so the push design should respond before it writes anything to storage.